A plumbing contractor keeps his accounts in MYOB and wants to compare this year with last year, see which customers look risky, and check what he owes suppliers.

In the report-builder skill of Anthropic's Small Business plugin, MYOB is a read-only ledger with the same P&L (profit and loss) and receivables shape as QuickBooks. Revenue, expenses and net profit come from the P&L, which offers a monthly or quarterly breakdown and a prior-year comparison. AR aging by customer, the view of who owes what, comes from outstanding customer balances and carries at-risk flags. AP, what the business owes, comes from outstanding payables. Sales totals come from sales invoice totals, and payment terms come from MYOB's standard payment terms. All three of the contractor's questions fall within that list.